Measured expectations for Claude API cost levers, such as prompt caching or batch processing, are drawn from Anthropic's published runs. They convey two things about each effect: which way it goes and roughly how large it is. They are directional and are not guarantees. A number becomes true for a given project only through validation, in which one change at a time is tested against that project's eval and kept or reverted.